**List Models (beta), Claude API**

`GET /v1/models` is the beta List Models endpoint of the Claude API. It returns the available models, and an application can read that response to determine which models it can use in the API. The order follows release date, with more recently released models listed first.

```bash
curl https://api.anthropic.com/v1/models \
    -H 'anthropic-version: 2026-10-21' \
    -H "Authorization: Bearer $ANTHROPIC_API_KEY"
```